**Questions and Answers: Existing Documents and the Lucid Connector**

*Is the Lucid connector only for making new diagrams?*
No. The Lucid connector in the Claude marketplace also works with Lucid documents that a user already has. From inside Claude, the user can search for them, retrieve them, share them and summarize them.

*What problem does it claim to solve?*
According to its marketplace listing, the integration removes the bottleneck of context-switching, which is the cost of jumping between applications, and supplies the AI with the visual context it needs to speed up the work. The listing says this holds whether someone is extracting insights from complex boards or jumpstarting a new process map.

*Which tools relate to sharing and images?*
The tool named for share links is `lucid_create_document_share_link`. Two others are named for images: `lucid_export_document_as_PNG`, where PNG is an image file format, and `lucid_fetch_item_image`.

*Are comments covered?*
Two tools are named for discussion on a document. One is `list_document_threads` and the other is `list_document_thread_comments`. Neither carries the `lucid_` prefix.

*What is available for retrieval, imports and integrations?*
The retrieval tools include `fetch`, `get_mcp_resource` and `lucid_get_script_catalog`. Imports appear as `import-claude-board-from-url` and `lucid_import_integration_cards`, and `lucid_list_integrations` is named for listing integrations.

*Do all the tool names follow one pattern?*
They do not. Most begin with `lucid_` and use underscores, but `import-claude-board-from-url` is written with hyphens and `fetch` is a single word.